**Q: I assume the check script in the "Ship Your First Managed Agent" workshop is an offline test that I run myself after each part. Correct?**

Neither half is right. The script drives the live API and prints PASS or FAIL per part:

```
python check.py --part N
```

Here `N` is the part number. Running it is the coding agent's job: the workshop's `AGENTS.md`, in Anthropic's anthropics/cwc-workshops repository, says the learner will not ask for the check, so the coding agent always runs it unprompted, fixes what fails and reruns it until it passes.

Once the part passes, the coding agent is told to explain its work in three short bullets: what changed, which Claude Managed Agents concept the change uses, and where to see it in the dashboard.